**Desktop app, Code tab, connected over SSH. Whose managed settings count, my laptop's or the server's?**

The server's, in the usual case. An SSH session in the Code tab of the Claude Desktop app runs Claude Code on the remote host, and it reads the managed settings file on that host. An `availableModels` allowlist delivered by file therefore belongs on the machine people connect to. The exception is a higher-ranked managed source: if one such as server-managed settings from the admin console takes priority, it wins over the remote host's file.